A studio manager at a design agency is deciding whether a Claude plugin would cover enough of his team's daily Canva work to be worth installing. He wants a plain inventory of what it can do.

The Canva plugin for Claude includes six specialized skills. The first edits existing designs. The second resizes designs for social platforms, namely Facebook, Instagram and LinkedIn. The third bulk-creates designs from spreadsheet data using brand templates, and it requires a Canva Enterprise plan. The fourth runs brand-kit compliance checks for colors, fonts and logo usage. The fifth gives structured design feedback on visual hierarchy and accessibility. The sixth automatically implements comment feedback left on designs. The manager can compare that list with his team's tasks, keeping in mind that the plugin requires connecting to the Canva MCP server.